Active (legacy) is the status that Claude Sonnet 5.5 holds. The model remains available for use, although Claude Sonnet 5.6 has become the current Sonnet model. Two dates frame its lifecycle. It was released on September 28, 2026, and its retirement will happen not sooner than September 28, 2027. The second date is a lower bound, not an announced retirement day.